The `medium` effort level serves as the baseline for tuning an application on Claude Opus 5.6. Effort is set on the Messages API through `output_config.effort` (`outputConfig.effort` in Java and PHP, `OutputConfig.Effort` in C# and Go). Begin at `medium`, then run several other levels against the application's own tasks and compare quality, cost, and latency. Testing is needed because a given level doesn't represent the same amount of thinking on every model.